When exploit windows shorten, two measurements matter most: how long an anomaly goes on before a human knows about it, and what fraction of alerts is actually investigated. They are also the measurements that AI automation has the greatest leverage to move. For those reasons Anthropic's guide "Zero Trust for AI Agents" tells teams to instrument them ahead of all other metrics, and it names them dwell time and coverage respectively.